**Q: My understanding is that /compact in Claude Code loses some detail but I can tell it what to prioritize. Correct?**

Correct on both points. `/compact` asks the model to summarize the conversation so far and then replaces the history with that summary. Anthropic's April 2026 session management guide calls it lossy, while noting that you don't have to write anything yourself and that Claude might be more thorough in including important learnings or files.

To steer the summary, pass instructions after the command:

```
/compact focus on the auth refactor, drop the test debugging
```

The guide suggests considering `/compact` when you are mid-task and the session is bloated with stale debugging or exploration.